**Local MCP approvals that take effect only after the trust dialog**

An approval for a `.mcp.json` server may sit in an untracked local file and still have no effect in a folder you have never trusted. Since v2.1.207, Claude Code holds such approvals back until the workspace trust dialog is accepted, because confirming that the file is untracked requires running git, which it does for this check only in trusted folders. Two locations skip the wait, both counting as your configuration home: the home directory, and any directory whose `.claude` is set as `CLAUDE_CONFIG_DIR`. The file this rule governs is `.claude/settings.local.json`.